Input tokens in a Claude API usage report arrive as four numbers rather than one: uncached input, cache reads, and two separate counts of cache writes. Generated text adds a fifth number. In the rows returned by the Usage and Cost Analytics API endpoint `GET /v1/organizations/analytics/usage`, they appear under these names:

```
uncached_input_tokens
cache_read_input_tokens
cache_creation.ephemeral_5m_input_tokens
cache_creation.ephemeral_1h_input_tokens
output_tokens
```

A script that totals cache writes therefore reads both `cache_creation` fields, not just one of them.